Priya, a backend developer at a logistics firm, is designing the database table for an app that posts to Zoom chat on behalf of individual dispatchers. She needs to know what to save after each dispatcher authorizes the app, so that it keeps working later.

The Team Chat token management example in the partner-built Zoom plugin, part of Anthropic's knowledge-work-plugins GitHub repository, lists three values that a Zoom Team Chat API app should store per user:

- `access_token`
- `refresh_token`
- `expires_at`

The third value, `expires_at`, is kept as an absolute timestamp, meaning a fixed point in time. That form lets the app compare it directly with the current time, as the example's proactive refresh check does: `now >= expires_at - 60s`.

Priya therefore gives every dispatcher a separate record holding those three fields.